# Comparison: conventions and hooks in the long-running primitives config

The `claude-code-config` directory of anthropics/cwc-long-running-agents, an Anthropic repository on GitHub, offers example versions of long-running agent primitives implemented as native Claude Code hooks. Users copy its `.claude/` folder into a project and adjust the file paths and matching rules, treating the folder as a place to start. Two kinds of file in that folder shape an agent's work: a document of conventions and a set of hook scripts. The table sets the document beside two hook-based primitives that can block an action.

| File | Kind | What it does | Condition |
|---|---|---|---|
| `.claude/CLAUDE.md` | Conventions | Sets out a progress-file convention, one feature at a time, and proof before passing | Written guidance for the agent |
| `.claude/hooks/track-read.sh` with `verify-gate.sh` | Hook pair | Denies marking a test as passing | Applies until evidence, such as a screenshot or console log, has been Read |
| `.claude/hooks/kill-switch.sh` | Single hook | Halts every tool call | Applies while `./AGENT_STOP` exists |

The two blocking primitives differ in scope. The hook pair targets one action, the marking of a test as passing, and the denial lifts once evidence has been opened. The kill switch covers all tool calls without distinction, and it stays in force during the entire time that the `./AGENT_STOP` file is present.

There is also an overlap between the first two rows. Proof before passing is stated as a convention in `.claude/CLAUDE.md`, and the pairing of `track-read.sh` and `verify-gate.sh` turns down a passing mark when no evidence has been Read.